**Do I have to write the skill file by hand to get a skill in Claude? I was told that's the only way.**

It isn't the only way. You can ask for a skill, which is a folder of written instructions that Claude follows, right in a chat. For an easy first test, try:

```
I want you to make a skill where every time I ask you to describe a dog, you write a description where every word starts with the letter A.
```

Claude may save the skill right away, which is fine, because you can still change it afterward. If Claude can't save skills for you, ask it for a step-by-step guide instead.